### Front-end to-do list for signing in with Claude

*First time doing this. What actually has to appear in my UI so people can sign in with Claude?*

Add the Claude sign-in button, and place it next to the other sign-in options that your application offers. The button is a link, and its `href` names the route on your own back end that starts the sign-in. In Anthropic's sample that route is `/auth/claude`:

```html
<a class="claude-button" href="/auth/claude">
  <!-- the Claude logo goes here as an inline <svg> -->
  Sign in with Claude
</a>
```

Include the Claude button CSS too, since the HTML depends on it. Signing in with Claude is part of Claude Platform OAuth, which is prerelease software in beta. It might not be suitable for production use, and its endpoints, parameters and behavior can change.